**After my code reads the file Claude asked to see, which role do I send the contents under? Assistant?**

Send them under `user`. With the text editor tool on the Messages API, a `view` command is handled in this order:

1. Take the file or directory path from Claude's tool use request.
2. Read the file's contents, or list the directory's contents.
3. If you set `max_characters` in the tool configuration (supported by `text_editor_20250728` and later), cut the file contents down to that length in your own code.
4. Continue the conversation with a new `user` message containing a `tool_result` content block that holds the output.

Step 3 is your application's job, since the tool is client-side and runs in your environment. A `tool_result` block is how Claude receives the outcome of the request it made in its `tool_use` block.